**I always figured output tokens count one for one against a Priority Tier commitment. Any exceptions?**

Just one. On the Claude API, a US-only inference request, meaning one sent with `inference_geo: "us"`, on a Claude 4.6 or later model counts each output token as 1.1 tokens of Priority Tier capacity. The same 1.1 rate applies to that request's input tokens. The figure mirrors pricing: US-only inference costs 1.1x on those models. A 1,000-token US-only reply from Claude Sonnet 4.6 therefore draws down 1,100 tokens of output capacity. Every other output token counts as 1 token per token. Priority Tier is usable only with an existing commitment; new ones are no longer sold, and service tiers are legacy.